**Q: My uploaded files survive when I delete a Claude Managed Agents session, so the reports the agent generated should survive too, shouldn't they?**

They won't. Files the session itself produced are scoped to that session and are deleted with it, so download what you need first. Memory stores, vaults, skills, environments, agents and files you uploaded all survive session deletion.

Deleting removes the session record, its events and its sandbox. Archiving is the gentler option: it preserves history and blocks new events. Neither operation is possible while the session is `running`.